**Q: I've been building on the Claude API for a while, and I'm now adding a feature where users say things like "follow up in 90 days." Should I trust Claude to work out the target date by itself?**

Give it a tool for that calculation. According to Claude Academy's "Building with the Claude API" course, Claude doesn't always handle time-based addition well, especially when looking many days into the future. The course says this of Claude generally and names no specific model version.

The fix is a reliable custom tool, one you build and provide, that adds a duration to a date time. The course's reminder project calls it "add duration to date time." With that tool available, Claude can hand off the arithmetic for a request like your 90-day follow-up and use the result.